# Glossary: file and location terms in the Claude SDK browser toolset

These terms apply to the beta browser toolset class in the Claude Python and TypeScript SDKs, through which Claude operates a web browser with the browser use tool.

**Driver.** The code you supply that operates the browser. The SDK sends it each call that passes your configured checks.

**Toolset process.** The process of the code that calls the API. The tool runner and `tool_result` (TypeScript: `toolResult`) both run the toolset there. If the browser sits in its own container, the toolset and the browser see different filesystems.

**Remote browser.** Any browser that shares no filesystem with the process running the SDK. A browser in another container qualifies, as does one you reach at a DevTools URL or one from a hosted browser service. The URL policy, request interception, and the `confirm` approval callable keep running in your process. The SDK has no way to detect that a browser is remote.

**`BetaFilePolicy`.** The policy that vets each upload's paths and document IDs. It also determines whether Claude sees the path of a download.

**`BetaLocalFilePolicy`** (TypeScript: `BetaNodeFilePolicy`). The shipped path check. It examines paths on the filesystem of the SDK's process. A remote browser reads and writes its own filesystem, so this check doesn't protect it.

**`file_upload`.** A toolset member that is off by default. For a remote browser, leave it off unless your driver has its own `BetaFilePolicy` that checks upload paths where the browser runs.

**Downloads.** A remote browser should refuse them. The exception is a browser whose own host has the confined download setup.